Group priority is the tenant's ordering of directory groups in Claude for Government, and it settles seat tier conflicts. When a provisioned user belongs to several groups mapped to seat tiers, the group highest in group priority decides the tier. Roles are settled another way, by an order that admins can't see or change, and **User** can win over **Owner**. For that reason, a group that includes Owners, such as an all-staff group, should not be mapped to **User**.